**Q: Which `ant` commands do what with profiles? I can't tell which one looks, which one edits and which one creates.**

In Anthropic's `ant` CLI, a profile is a named login with its own config, and three commands cover those jobs:

```sh
ant profile list                                             # inspect
ant profile set workspace_id wrkspc_01... --profile sandbox  # edit
ant auth login --profile sandbox                             # create if missing
```

`ant profile set` changes config keys such as `workspace_id`, `base_url` and `organization_id`, but only on a profile that already exists. It never creates one. For a brand-new `sandbox` profile, the login has to come first. An edit also doesn't rebind credentials that were already issued, so run `ant auth login` again under that profile to mint a token for the new target.